Wei, a front-end engineer, is about to demo a checkout flow and wants to confirm that Claude in VS Code is still linked to her browser. She remembers two similar-looking inputs and can't recall which one shows the link and which one gives Claude work.

Both go in the prompt box of the Claude Code VS Code extension, and they do different jobs. Typing `/chrome` lets her check or manage the connection to Chrome, so it answers her question. Typing `@browser` followed by a task is how she gives Claude something to do in the browser, provided she has checked the Claude in Chrome prerequisites. After looking at the connection with `/chrome`, she could send a task using her own app's address:

```text
@browser go to localhost:3000 and check the console for errors
```